**Atomic updates to plugin settings files**

An atomic update, in the plugin-dev plugin-settings reference, means changing a Claude Code plugin's `.claude/plugin-name.local.md` file by writing the new content to a temp file and then moving that file over the original. The stated reason is that it prevents corruption if the process is interrupted. Editing in place with `sed -i` appears among the reference's anti-patterns, since an interruption can corrupt the file.

```bash
TEMP_FILE="${FILE}.tmp.$$"
sed "s/^field: .*/field: $NEW_VALUE/" "$FILE" > "$TEMP_FILE"
mv "$TEMP_FILE" "$FILE"
```